**How to run Claude Sonnet 4.6 at medium effort for computer use**

Adaptive thinking lets Claude decide how much to reason before acting, and an effort level controls the depth. Anthropic's May 13, 2026 article "Best practices for computer and browser use with Claude" gives this request as its medium-effort example:

```python
import anthropic

client = anthropic.Anthropic()

response = client.beta.messages.create(
    model="claude-sonnet-4-6",
    max_tokens=16000,
    betas=["computer-use-2025-11-24"],
    thinking={"type": "adaptive"},
    output_config={"effort": "medium"},
    messages=[...],
    tools=[
        {
            "type": "computer_20251124",
            "name": "computer",
            "display_width_px": 1280,
            "display_height_px": 720,
        }
    ],
)
```

1. Turn on adaptive thinking with `thinking={"type": "adaptive"}` and set the level in `output_config`.
2. Resist raising the effort by reflex. Anthropic's explanation, in guidance covering the Claude 4.6 family and Claude Opus 4.7, is that UI automation differs from coding or math. Most actions are perceptual and mechanical, such as identifying the right element and clicking in the right place, rather than deeply logical.
3. Recognize where reasoning pays off. Anthropic lists four situations: planning a multi-step sequence before starting, recovering from an unexpected UI state such as a dialog nobody anticipated, cross-referencing the screen against the task instructions, and completing challenging projects on professional software.
4. Note what the tool type brings with it. Because the request uses the official `computer_20251124` tool through the API, Anthropic's prompt injection classifiers run automatically on every request. These classifiers evaluate screenshots and other content for adversarial instructions. They are on by default and need no configuration. Running in parallel with the main model inference, they add approximately zero latency and no additional cost.